**Rules for starting workflow runs**

A workflow run is one execution of a program that an agent writes to coordinate many other agents, a beta capability of Claude Managed Agents called dynamic workflows. The right to start one belongs solely to the agent on the session's primary thread. Agents placed in a run's own threads lack that right, which keeps runs from nesting inside each other. No lifetime total restricts the session: it may start any number of runs, subject to a separate limit on how many are open at once (10 by default).